`thinking.type` has a timing rule on the Claude Messages API: its value should change between conversation turns and never during a tool loop. A tool loop is the stretch in which Claude calls tools and the application returns results before the turn is finished. An application that turns thinking off or back on, for instance with `"disabled"` on Claude Haiku 5.5 at `high` effort or lower, waits for the loop to end first.